**Haiku, Sonnet and Opus compared in the tau2-bench sweep grid**

A cell is one combination of model, thinking setting and effort level. The eval-audit-and-sweep skill in Anthropic's Picking the Right Model workshop gives its three models different numbers of cells on Sierra's `tau2-bench`, because the models accept different parameters.

| Model | Thinking off | Thinking on | Effort levels | Cells |
|---|---|---|---|---|
| `claude-haiku-4-5` | empty value | `{"type":"enabled","budget_tokens":4096}` | none | 2 |
| `claude-sonnet-4-6` | empty value | `{"type":"adaptive"}` | `low`, `medium`, `high` | 6 |
| `claude-opus-4-7` | empty value | `{"type":"adaptive"}` | `low`, `medium`, `high` | 6 |

The skill explains the gap: `claude-haiku-4-5` rejects `adaptive` thinking and lacks an `effort` parameter, so its thinking-on cell uses `budget_tokens` instead. The Sonnet and Opus models accept both controls, and two thinking states times three effort levels gives six cells apiece.

Each cell's settings reach the model through a helper, `_sweep_extra_kwargs()`, that the skill adds to tau2's agent code. Its core lines are:

```python
if thinking:
    extra["thinking"] = json.loads(thinking)
if effort:
    extra["output_config"] = {"effort": effort}
if thinking or effort:
    extra["temperature"] = 1
    extra["max_tokens"] = 16000
```

Here `thinking` comes from the environment variable `TAU2_AGENT_THINKING` and `effort` from `TAU2_AGENT_EFFORT`. A Sonnet cell with thinking off but an effort level set therefore still runs at `temperature` 1 with `max_tokens` 16000.

LiteLLM's `reasoning_effort` is not an acceptable substitute. The skill notes that it translates to `thinking.type.enabled`, a value that Opus-4-7 rejects.

The grid is meant to run whole. Claude is told to remove a model only when the user has no API access to it, and never to shorten the list to save money or time.